**The `validate_*` pair under `/v1/organizations/plugin_marketplaces`**

`validate_repository` and its sibling `validate_archive` are `POST` endpoints of the Plugins API, which is offered to Claude Enterprise organizations but not to Claude Console organizations or those with HIPAA readiness enabled. Each reports what synchronizing a plugin marketplace would do. `POST /v1/organizations/plugin_marketplaces/validate_repository` reads a public GitHub repository, while `POST /v1/organizations/plugin_marketplaces/validate_archive` reads a `.zip` of the marketplace directory that you upload. Both leave the organization as it was: no repository gets connected, no content is kept, and the Activity Feed gains no entry.